**`/mcp` and left-out tools in Claude Code**

The `/mcp` command in Claude Code was improved in version 2.1.323, released November 12, 2026, to report on tools that were left out. For an MCP (Model Context Protocol) server, it shows how many of the server's tools were omitted because the API would reject their input schema, and it gives the reason.

```
/mcp
```